**What's the difference between the two input-token limit types for Claude workspaces? One has "cache_aware" in the name.**

They differ in whether cache reads, meaning input tokens read from the cache, count against the limit. `input_tokens_per_minute` counts every input token, cache reads included. `input_tokens_per_minute_cache_aware` leaves cache reads out of the count.

On current models, the organization's input-token limit usually has the `input_tokens_per_minute_cache_aware` type. You choose between them in the `type` field of a `limits` item when calling Set Workspace Rate Limits, `POST /v1/organizations/workspaces/{workspace_id}/rate_limits/{rate_limit_id}`, in the Claude API's beta organization reference. A workspace limit of either type applies alongside the organization's limit.